**Choosing which workflows become Agent Skills, and how wide to make them**

Before anyone writes a `SKILL.md` file, an organization building on Claude Platform has to decide what deserves an Agent Skill, a directory of instructions and resources that guides Claude through a workflow. That decision is the plan stage, the first of six. It is followed by create and review, test, deploy, monitor, and finally iterate or deprecate.

Three traits mark a promising workflow: it is repetitive, it is error-prone, or it requires specialized knowledge. Planners list such workflows, map each to an organizational role, and determine which are candidates for Skills.

Scope is the next question. A sales team that formats reports, queries pipeline data, and updates CRM records might be tempted to write one multipurpose Skill. The recommended start is three narrow ones: `formatting-sales-reports`, `querying-pipeline-data`, and `updating-crm-records`. Once usage patterns emerge across the organization, related Skills can be consolidated, and these three might become `sales-operations`. The merge has a condition: evaluations of the combined Skill must confirm that it performs equivalently to the individual Skills it replaces.

Evaluation matters from the first narrow Skill onward, because adding a Skill can make an agent worse. Degradation comes from three directions: the Skill triggers incorrectly, it conflicts with other Skills, or its instructions are poor. An enterprise therefore requires evaluation ahead of any production deployment, whether the candidate is a single-workflow Skill or a consolidated one.